*Require approved client app* is a deprecated Conditional Access grant that blocks nested app authentication (NAA), the broker-based sign-in that the Claude Office add-in uses in desktop Office and Outlook web. It matters when troubleshooting `Tag: 9n156` on Outlook for Mac. The claude-for-msft-365-install plugin's Entra app guide puts that error almost always down to a sovereign-cloud account meeting a commercially registered app, but when the Entra app is already in the right cloud, it directs the admin to check Conditional Access for this grant.